Someone who has never written code or used a command line can still learn to delegate multi-step work to Claude. Being at ease with ordinary desktop applications is enough background for the Claude Academy course "Introduction to Claude Cowork," which teaches how Claude works directly with files, folders, and apps. The learner does need a paid Claude plan to follow it.